**I keep finding different Anthropic instructions: one for offering EFS, one for internal EFS, one called User profiles. How do I pick?**

Two things decide it: who uses Claude, and which terms your company accepted.

- **You serve Claude to your own customers.** Follow the setup for offering Enterprise Frontier Safeguards (EFS) to customers. It's in beta and requires Anthropic's approval.
- **You want EFS for your own team's work.** Get EFS for your internal organization.
- **You accepted only the zero data retention (ZDR) terms, not the EFS terms.** Follow the User profiles guide instead.

Check the terms before you start, because accepting the ZDR terms alone doesn't put you on the path for offering EFS to customers.